Picture two customers of the same Claude Platform vendor, both of whom applied to Anthropic for zero data retention (ZDR). Anthropic has approved one, which makes it "eligible" for a workspace with ZDR. The other is still under review, so every request it makes to models the vendor's terms cover belongs in a workspace with 30-day retention. Creating and testing that pair of workspaces is the first step of the end-customer application path, called separating traffic.